Retry code that still sends a header dated 2026-06-01 may already satisfy the beta requirement for redeeming a refusal's token on the Messages API. Which of the two June headers it sends matters. On Amazon Bedrock, Amazon Bedrock (bedrock-runtime) and Claude Models on Google Cloud (Google managed), the only June choice is `fallback-credit-2026-06-01`. On Microsoft Foundry, the Claude API, Claude Platform on AWS and the Anthropic managed Google Cloud offering, `server-side-fallback-2026-06-01` is listed beside it. The beta in question, fallback credit, lowers the price of retrying on a second model.